The environment variable credential is the credential type in self-hosted Claude Managed Agents for secrets that an agent's commands use when they call a service. Inside the sandbox there is just a placeholder. When a request heads to one of the hosts that the credential lists, the egress gateway, a proxy named `cma-egress`, puts in the real value. Because that gateway is off by default and the server accepts these credentials only with it on, enable it first.